**Looking at a failed run before writing a parser**

Before anyone writes stream-parsing code to investigate a Claude Managed Agents run, a person with the Developer or Admin role (no other role has access) can examine it visually. A list of sessions, a minimap of the timeline, the transcript and a side panel called the Inspector are all in one place. For error reports, the session URL accepts `?event={event_id}` to land on one event, useful alongside the Console link. Choose **Managed Agents** and then **Sessions** in the Console sidebar to reach this tool, the Console session viewer.